A platform architect can read a database's code online for free and assumes it is therefore open source, fine to build a commercial product on. The `oss-review` skill in the ip-legal plugin of Anthropic's claude-for-legal repository would not accept that assumption. It has a bucket called non-OSI source-available, for licenses whose code is available but which are not open source: SSPL, BUSL, Commons Clause, Elastic License, Confluent Community and the fair-source family. They restrict commercial use, competing-service use or both, so the specific license has to be read.

A further bucket, "other / custom / unknown," holds vendor-specific and proprietary licenses, packages with a missing license file, and packages whose license file conflicts with the file headers. For those the skill's instruction to Claude is "Stop — do not treat as permissive by default."